An auction house imports Claude-written lot descriptions from a finished bulk job into its catalog. The import script reads `msg.content[0].text`, which assumes that the message has a first content block and that the block is text. The developer wants a line that doesn't depend on either assumption.

For a succeeded result from the Message Batches API, the message sits in `result.result.message`, and its `content` is a list of blocks that each have a `type`. In the Anthropic Python SDK, a generator passed to `next` filters on that type:

```python
for result in client.messages.batches.results(batch.id):
    if result.result.type == "succeeded":
        msg = result.result.message
        text = next((b.text for b in msg.content if b.type == "text"), "")
```

The expression returns the first block of type `"text"`, wherever it sits in the list. When no text block exists, the second argument supplies an empty string.